**Briefing: what Claude builds inside Fibery**

*The platform.* Fibery is modular, which means teams assemble the tools they work with inside it. The Claude marketplace listing for its plugin describes it as "an operating system for orgs run by nerds" and claims that because everything can link to everything else, work does not get lost between teams.

*The build process.* According to the listing, Claude first asks what it needs to know about how a team works. It then sets up databases, workflows, views and automations, along with sample data so the team can try the setup. The user can ask for changes afterward, such as adding a priority field or grouping a board by stage, and can save a finished setup as a recipe for the next team.

*Tools for structure.* The plugin lists `create_databases`, `create_entities`, `create_automation` and `create_report`, plus two tools for custom apps, `create_custom_app` and `create_custom_app_dev_token`.

*Tools for fields.* Five tools create fields: `create_primitive_fields`, `create_relation_fields`, `create_formula_field`, `create_multi_select_fields` and `create_files_fields`. Another five convert them: `convert_date_fields`, `convert_formula_field`, `convert_number_fields`, `convert_relation_fields` and `convert_select_fields`. Relation and formula fields appear in both groups by name, while date and number fields appear by name only among the conversion tools.